# Decision guide: which dimension answers your cost question?

The Claude API's beta Get Cost By Dimension endpoint (`GET /v1/organizations/analytics/cost`) breaks cost out by whatever you list in `group_by[]`. Each of the following dimensions appears in a row's `group` object only when you group by it.

**"Which API key is the spend running through?"** Group by `api_key_id`. The row shows the tagged ID of the key that authenticated the requests, regardless of which identity the `actor` dimension resolves to. Usage that no API key authenticated has a null value.

**"Which of our agents costs the most?"** Group by `agent_id`. It identifies the Claude Managed Agents agent whose session incurred the usage, and it is null for anything outside a managed session.

**"What does each claude.ai Project cost?"** Group by `claude_project_id`, provided the organization is on Claude Enterprise. Where the organization can't use this dimension, a request that groups or filters by it gets a 400. The value is a Project ID such as `claude_proj_...` or `chan_...` and never the Project name. This grouping cannot be combined with `group_by[]=rbac_group_id` or the `rbac_group_ids[]` filter, and it has its own limits on date range and bucket width.

**"What kind of Slack activity drives our Claude Tag cost?"** Group by `claude_tag_category`. Claude Tag is Claude in Slack, and its spend falls into five categories:

- `engaged`: a person addressed Claude in a channel or thread.
- `proactive`: Claude responded without being addressed.
- `scheduled`: a scheduled routine ran.
- `monitoring`: Claude was watching a channel it was asked to monitor.
- `dm`: direct messages with Claude.

Usage that is not Claude Tag has a null category, and new categories may be added over time.